`RequestID` and `ID` belong to two different objects in the Anthropic C# SDK. `RequestID` is a property of the raw response that `client.WithRawResponse` returns, and it contains the request id of the Claude API call. `ID` is a property of the `Message` obtained by awaiting `Deserialize()` on that raw response.

```csharp
using var response = await client.WithRawResponse.Messages.Create(new MessageCreateParams
{
    Model = "claude-opus-5-6",
    MaxTokens = 1024,
    Messages = [new UserMessageParam { Content = "Hello" }],
});

Console.WriteLine(response.RequestID);   // on the raw response

Message message = await response.Deserialize();
Console.WriteLine(message.ID);           // on the Message
```